**After a fallback kicks in, do I have to stitch two streams together?**

I had assumed that a second model means a second stream, so I started writing merge logic for our Claude frontend.

**Answer:** You can drop it. Fallback means continuing a refused response on another model, and both forms deliver into the stream you already have open. Whether the API retries (server-side fallback) or the SDK retries (client-side fallback), the second model's events are added to that same stream, and your handler keeps reading. Claude Haiku 5.5 is the exception to plan for: it offers no server-side fallback, and client-side fallback retries just some of its in-stream refusals. Keep checking the stop reason for `"refusal"` at the end.